Verbs of interaction are prompt phrases such as "mess with," "watch what happens," and "feel why." In a Claude.ai chat, Claude reads them as a signal to build a blank canvas, meaning an empty interactive visual that the user fills and manipulates, like a scatter plot with draggable points. A prompt that says only "explain" tends to get a different result: a pre-loaded demo that the user watches.